Gabriel supports a multilingual customer service team. He wants Claude switched on in their Slack channel from his onboarding script, with a standing rule to match each asker's language.

One request to the Claude Tag API (beta, Claude Enterprise plan) sets up the channel. It sends Slack's workspace and channel IDs along with any settings:

```bash
curl -X POST \
  "https://api.anthropic.com/v1/organizations/claude_tag/slack_channels" \
  -H "content-type: application/json" \
  -H "x-api-key: $ANTHROPIC_API_KEY" \
  -H "anthropic-version: 2026-10-21" \
  -H "anthropic-beta: experimental-claude-tag-2026-10-21" \
  -d '{
    "slack": {
      "workspace_id": "T01ABCD2EFG",
      "channel_id": "C05HJKL6MNP"
    },
    "settings": {
      "enabled": true,
      "instructions": "Answer in the language of the question."
    }
  }'
```

The call doesn't put Claude into the channel in Slack. A person in the channel still has to add it, so Gabriel asks the team lead to do so. Order matters for private channels: Claude has to be added in Slack first.